The pair `{"application": "claude-ai", "client": "web"}` answers two questions about a governed request. The Claude product it came from is under `application`, and the kind of app is under `client`. An AI security server, the HTTPS service that returns allow or deny verdicts to Anthropic, finds this pair in the `source` object of the prompt frame. Prompt frames are sent by Inference hooks, which only Claude Enterprise organizations can use.